A freelance developer has a short deadline to deliver a Windows app for a yoga studio's remote classes. The studio wants the Zoom participants arranged its own way, with a branded toolbar of buttons around them, and nothing done to the picture itself. For a job like this, the Meeting SDK (Windows) skill in the Zoom plugin (part of Anthropic's knowledge-work-plugins repository) points to the SDK-Rendered approach, which uses `ICustomizedVideoContainer`. The skill names it as the right choice when a meeting window with custom layout is all that is needed, when the developer wants their own toolbar or controls around the video, when development speed matters, and when the video pixels need no touching. The SDK draws video with Direct3D, so there is less code. The developer enables `ENABLE_CUSTOMIZED_UI_FLAG`, calls `ICustomizedUIMgr::CreateVideoContainer()`, adds elements with `ICustomizedVideoContainer::CreateVideoElement()`, and places them with `IVideoRenderElement::SetPos(RECT)`.